An admin integration built on the Claude Enterprise Spend Limits API can read, approve and deny members' requests for a higher limit, but it cannot file one through that API. Filing happens in claude.ai: a member who wants more room to spend clicks the **Request more usage** button there. That click produces the object called a spend limit increase request.